Sheet music reaches a choir library app from several places: saved files, text built in memory and output from a converter subprocess. The Ruby developer wants to know which forms can go to the Claude API without first writing everything to disk.

File upload parameters in the Anthropic Ruby SDK accept raw contents, a `Pathname`, a `StringIO`, an `Anthropic::FilePart` (a wrapper that sets file name and content type) or a raw `IO` descriptor.

```ruby
require "pathname"
require "stringio"
anthropic = Anthropic::Client.new

anthropic.files.upload(file: Pathname("/path/to/file"))
anthropic.files.upload(file: File.read("/path/to/file"))
anthropic.files.upload(file: StringIO.new("Alto part notes"))
```

The raw `IO` form carries a cost: it disables retries. The library cannot determine whether the descriptor is a file or a pipe, and a pipe cannot be rewound for another attempt. Reading the converter's output first and passing those contents avoids handing over a raw descriptor.